`references/tool-design.md`, `references/auth.md` and `references/versions.md` are three of the reference files that accompany the `build-mcp-server` skill in Anthropic's `mcp-server-dev` plugin for building Model Context Protocol (MCP) servers. The tool-design file is about writing tool descriptions and schemas that Claude understands well. The auth file covers OAuth, the CIMD and DCR auth flows, and token storage patterns. The versions file is a ledger of version-sensitive claims, to be checked when updating.